Poptin is suggested as an option to consider when the recipient is already subscribed, and the other stated choice is for users to keep using their current email sender. This guidance on senders appears in the claude.com listing for Transactional Email & Deliverability - Automations.app, a Claude marketplace plugin with 8 skills for building transactional emails.